**Q: I started the Microsoft sign-in in Claude Desktop, went for coffee, and came back to a failed attempt. How long do I get? We use it on 3P with Microsoft Foundry.**

Every Entra ID sign-in attempt has a time limit, and its length depends on the flow that your administrator chose with `inferenceFoundryAuthFlow`. The device-code flow, where you enter a code at microsoft.com/devicelogin, allows five minutes. The broker flow, which uses the operating system's identity broker, also allows five minutes. The browser flow allows ten minutes. If you don't finish within the limit, the attempt fails, and you can click **Sign in with Microsoft** to start again.